**How far back can `updated_at.gte` go?**

*Hi! I'd love to backfill six months of cloud sessions by activity date from the Compliance API. Possible in one poll?*

No, the window is 30 days. On the first page of a poll against `GET /v1/compliance/apps/sessions/remote` with `order_by=updated_at`, the value of `updated_at.gte` or `updated_at.gt` must fall within the last 30 days.

For a backfill, list every session in the default order (`order_by=created_at`, newest first) and begin polling afterward. The same step applies when your poller has been idle for longer than the window: do one default-order listing of every session, then poll again. This endpoint is available only to Claude Enterprise organizations.